**Questions from members of older MCP community groups about SEP-1302**

SEP-1302 is a Final, Standards Track proposal created on 2025-08-05 for Model Context Protocol (MCP) governance. These answers describe the design as accepted, which is preserved as a historical record.

*Did my existing group have to reorganize?* No. The Community Working Groups (CWG) and the Steering working groups had a simple migration path: each was classed as either "working" or "interest". Working Groups produce deliverables, and Interest Groups discuss problems. The proposal stayed out of the way of anything that was already working in a group's structure.

*Where did the two categories come from?* They came from experience with the informal groups in the CWG Discord and with the Steering Committee Working Groups. W3C, which also has Working Groups and Interest Groups, is cited as precedent.

*Is there an election for group leaders?* No. One aim was to introduce no elections, appointments or other new notions of leadership. New groups are approved by community moderators, subject to veto by core maintainers. Facilitators nominate themselves, and maintainership status is unchanged.

*Then how does someone move towards becoming a maintainer?* The route has four stages. A newcomer begins by joining the Discord, following relevant Interest Groups, attending live calls and taking part. Next comes offering to facilitate calls and bringing use cases to SEP proposals and other work. Contributing to Working Group work follows, once the person is comfortable with deliverables. After a period of doing this, Working Group maintainers may notice the contributor and nominate them as a new maintainer.